Reading a flagged message is the one Compliance API operation that calls for an access token in place of a key. An integration that already reaches the Safety Case endpoints with a key therefore still needs a token for that step. The keys those Safety Case endpoints take are some Compliance Access Keys and Console Admin API keys.